**Following a tutorial in the Claude docs, but my account is Claude Models on Google Cloud (Anthropic managed). Which lines of the Python sample do I edit?**

Two of them: the import and the line that constructs the client. SDK samples across the Claude documentation build the standard Claude API client and read an API key, and neither suits your account. Swap in these:

```python
from anthropic import AnthropicGoogleCloud

client = AnthropicGoogleCloud()
```

The calls that follow, such as `client.messages.create(...)`, can remain as the tutorial wrote them. `AnthropicGoogleCloud` resolves your Google credentials and builds the base URL from your project, location, and workspace ID. It's in beta, and you install it with `pip install -U "anthropic[google_cloud]"`. The same import-and-constructor swap applies in the other SDK languages, each with its own client name.